Priya runs a small online furniture shop and has 800 product reviews to summarize by the weekend. Her Python script loops over them one call at a time at standard pricing, even though nobody is waiting for the answers.

The Batch API on the Claude API fits this job. It processes a set of requests asynchronously within 24 hours and bills every token at 50% off. In the Anthropic Python SDK she submits the job with `client.messages.batches.create`. Each entry has a `custom_id` that identifies it and a `params` object holding the same parameters as a normal `client.messages.create` call. Below, `MODEL` is her model string and `reviews` is her list of records.

```python
import anthropic

client = anthropic.Anthropic()
batch = client.messages.batches.create(
    requests=[
        {
            "custom_id": r["id"],
            "params": {
                "model": MODEL,
                "max_tokens": 1024,
                "system": "Summarize the review in one sentence.",
                "messages": [{"role": "user", "content": r["text"]}],
            },
        }
        for r in reviews
    ]
)
```